One million tokens of context on Claude Models on Google Cloud (Google managed) means choosing a Claude 4.6 or later model, such as Claude Opus 4.6 or Claude Sonnet 4.6, or Claude Mythos Preview, a research preview offered to invited customers. The remaining models, Claude Haiku 4.5 (`claude-haiku-4-5@20251001`) among them, have 200k tokens. Fitting within the token count is not always enough when you send many images or large documents, since you might first run into Agent Platform's 30 MB request payload limit.